Mei's travel-agency app asks Claude which destination guides best answer a traveler's question, then picks through the prose reply with string matching to find the chosen guides. The matching breaks whenever the wording shifts.

The re-ranking prompt in the Claude Academy course on Claude with Google Cloud's Vertex AI spells out the reply format instead. Re-ranking is the step where Claude reorders candidate documents from a search. After presenting the question and the documents with their ids, the prompt says "Respond in the following format:" and shows this JSON shape:

```json
{
"document_ids": str[] # List document ids, {k} elements long, sorted in order of decreasing relevance
}
```

The requested answer is an object with one key, `document_ids`, holding a list of ids. That list is k elements long, k being the number of documents wanted, and the most relevant id comes first. Mei's code parses the JSON and reads the ids in order.